Fewer member tools mean fewer input tokens per request for Claude's computer use and browser use toolsets, and more members mean more. On a supported model other than Claude Sonnet 5, `computer_toolset_20260801` drops from about 4,520 tokens to about 4,110 without `zoom`, a saving of around 410. On such a model, `browser_toolset_20260801` rises from about 6,610 to about 7,490 with all four optional members on, an increase of around 880. Members of either toolset are turned off through `configs`.